**Q: Why is the Claude for Manufacturing floor setup asking who I am? Can't it use my account name?**

It is not allowed to. Before saving a floor layout, the `daily-production-report` skill requires a name or role to put on the confirmation of the machine-to-asset matches. Claude is told to ask the user for it and never to take it from the account. The rule is stated as "No name or role, no save". If you approve the matches but give neither, Claude asks again, and the rows keep the status `proposed` until one is given. A role is accepted in place of a personal name, so either one lets the save go ahead.